An independent bookshop's agent uses the shop's own stock lookup, built-in tools and an MCP server. The developer keeps three separate lists of requests and copies whole event payloads around, unsure which parts matter.

One map is enough in the TypeScript reference custom tool loop for Claude Managed Agents, the client pattern for answering tool calls. It stores `agent.custom_tool_use`, `agent.tool_use` and `agent.mcp_tool_use` events together by event ID, using SDK types:

```typescript
type ToolCall =
  | Anthropic.Beta.Sessions.BetaManagedAgentsAgentCustomToolUseEvent
  | Anthropic.Beta.Sessions.BetaManagedAgentsAgentToolUseEvent
  | Anthropic.Beta.Sessions.BetaManagedAgentsAgentMCPToolUseEvent;

const calls = new Map<string, ToolCall>();
```

The loop reads six fields from a call. `id` identifies it in replies, and `type` tells custom calls from the rest. `name` and `input` go to the approval prompt and the tool. `evaluated_permission` supplies the starting state, and `session_thread_id` lets the loop drop a thread's calls together.